**Code review: missing token for a linked customer**

*A teammate passes whatever our secret store returns straight into the Anthropic Python SDK. Reasonable, or should I block the merge?*

Block it until there's a check. When the lookup finds no Linked billing access token for the customer, the code has to stop before the client is built. Handed a null token, the SDK might fall back to your own credential, and you would be billed instead of the customer.

```python
import anthropic

if not customer_access_token:
    raise RuntimeError("No access token for this customer")

client = anthropic.Anthropic(auth_token=customer_access_token)
```

The token here is the per-customer OAuth credential from Claude Platform OAuth's Linked billing, a beta feature, and it can bill only that customer.